A finance team wants Claude to post numbers from BigQuery in their Slack channel for everyone. One analyst has BigQuery linked to her personal claude.ai account, and the team hoped that would be enough.

It covers only her. Claude Tag, which is Claude in Slack channels on Team and Enterprise plans, needs its own account in a tool before it can do a channel's shared work there. The analyst's own connector (the tool on her claude.ai account) can still serve her own requests once she allows it.

For the team's report, create an account for Claude Tag in the tool. Usually that account is an email address Claude Tag can be invited with. Some tools don't support email accounts and offer service accounts instead, which serve the same purpose.